**How many pages Claude can take in during a chat on a paid plan**

Roughly 500 pages of text or more, equal to 200K+ tokens, is what a Pro, Max, Ultra, Team or Enterprise user can have Claude ingest in chat when the chosen model is not one of the twelve with bigger capacity. Those twelve are Claude Haiku 5.5, Claude Sonnet 4.6, 5 and 5.5, Claude Opus 4.6, 4.7, 4.8, 5 and 5.5, and Claude Fable 5, 5.1 and 5.2. Any other model used for chatting has a 200K context window.